**Question:** Did Claude Sonnet 4.5 and Claude Haiku 4.5 ship together? And how did Anthropic position one against the other at the time?

**Answer:** They arrived about two weeks apart. Claude Sonnet 4.5 launched first, on September 29, 2025, and Anthropic presented it as its best model at that point for complex agents and coding, with the highest intelligence across most tasks. Claude Haiku 4.5 followed on October 15, 2025 as the fastest and most intelligent Haiku model so far, with near-frontier performance. Its intended uses were real-time applications, high-volume processing, and cost-sensitive deployments that need strong reasoning. Both descriptions belong to their launch dates; later models such as Claude Opus 4.5 (November 24, 2025) and Claude Sonnet 4.6 (February 17, 2026) came afterward.